**A colleague told me the Optilogic integration lets Claude manage files and databases, not just read them. Is she right?**

She is right, based on the tool names in Optilogic's Claude Marketplace listing. Optilogic is a supply chain design and decision intelligence platform, and its integration for Claude includes six file tools: `list_files`, `read_file`, `copy_file`, `move_file`, `delete_file` and `share_file`. Two more tools act on folders, namely `delete_folder` and `share_folder`. The database group has four tools: `create_database`, `list_databases`, `list_database_templates` and `rename_database`. Several of these names refer to changes such as copying, moving, deleting, sharing, creating and renaming, which go beyond listing and reading.